**What keeps the logo and label centered**

Logo and words sit side by side in the middle of the control without extra layout code from the app. `display: inline-flex` places them in a row, while `align-items: center` and `justify-content: center` center them. The SVG has `flex: none`, the box uses `box-sizing: border-box`, and `cursor: pointer` sets the cursor. All but the SVG setting, which is in `.claude-button svg`, come from the `.claude-button` rule in the CSS for the Claude button of Claude Platform OAuth, a beta service.